Two quotes are on the table at a nonprofit that matches volunteers with local causes. One covers paid staff to read every public post. The other covers a contractor who would build and host a custom classifier. Both exceed the budget, and the developer is asked for a third option.

The quotes reflect a general pattern. Traditional machine learning (ML) methods demand significant engineering resources, ML expertise and infrastructure spending, and human moderation systems cost more still. With Claude, a sophisticated content moderation system can be operational in significantly less time and at a much lower cost.

The developer's proposal can be short: collect examples of posts to flag and to allow, turn them into a category list, and write a Claude API prompt that defines the moderation needs. Where cost is a concern, a smaller model such as Claude Haiku 5.5 is an excellent choice for its cost-effectiveness.